**Read-only MCP tools that run without a prompt**

Prompt-free read-only tools are MCP tools that Claude calls without asking the user in tasks, chats, and scheduled tasks in the Claude tab. The behavior exists in Claude Desktop on 3P 20.3155.0 or later. A tool qualifies when it has no entry in `toolPolicy` (the administrator's per-tool approval setting), when its server marks it as read-only, and when that server is one Claude Desktop recognizes. The recognized servers are certain Microsoft 365 servers, Google's own servers for several of its apps, and servers that some other vendors run themselves.